`client.beta.sessions.events.send` is the Anthropic TypeScript SDK method that sends events to a beta Managed Agents session. Its first argument is `sessionID`, which identifies the session, and its second is an object of request parameters. The method issues `POST /v1/sessions/{session_id}/events`, and its return type is `BetaManagedAgentsSendSessionEvents`.

```
client.beta.sessions.events.send(sessionID, { ...params }) -> BetaManagedAgentsSendSessionEvents
```